**"Restrict organization creation" in Claude**

"Restrict organization creation" is a setting in a Claude organization's Identity and access settings that prevents unprovisioned people from creating free accounts. With it enabled, a blocked person sees a clear error instead of landing on a personal account. It matters during an Okta SSO/SCIM email mismatch (Enterprise plans and Console organizations using SCIM provisioning): if it was off, some people may have created rogue free personal Claude accounts. Removing those accounts requires contacting Support.